Sector-specific multiples are among the choices that the initiating-coverage skill's valuation reference offers when an analyst picks a multiple for trading comps, the method of valuing a company against similar public ones. The reference, part of the equity-research plugin in Anthropic's anthropics/financial-services repository, lists three: P/B (Price/Book) for banks, EV/Production (enterprise value over production) for oil and gas, and EV/Subscriber (enterprise value per subscriber) for media.